**Blank file, no plan. In what order would you write the parts of a prompt for a Claude customer support chatbot?**

Follow the three layers of Anthropic's Python car insurance example, which lives in `config.py`.

1. **Static context.** This is fixed information about the company and its products, such as business hours and coverage lists. The example uses `STATIC_GREETINGS_AND_GENERAL`, `STATIC_CAR_INSURANCE`, and `STATIC_ELECTRIC_CAR_INSURANCE`.
2. **Sample conversations.** The `EXAMPLES` constant holds customer exchanges that show good replies.
3. **Guardrails.** The dos and don'ts go in `ADDITIONAL_GUARDRAILS`.

Only after all three layers exist are they merged into one string, `TASK_SPECIFIC_INSTRUCTIONS`. Writing one part at a time makes debugging easier, since each piece can be adjusted quickly on its own. The role description, `IDENTITY`, is written separately as the system prompt.